**My understanding is that adding hooks to Claude Code barely touches the context window, unlike stuffing more into CLAUDE.md. Is that so?**

That's right: hooks have a low context cost. Their configuration and instructions live outside the main context window, so they are not loaded into it the way CLAUDE.md lines are. The work happens elsewhere too. For command, http and mcp_tool hooks, the Claude Code harness runs the handler itself. For prompt and agent hooks, the harness makes model calls that use separate windows. Low does not mean zero, since some hook output, such as a blocking error, can still come back into the main context.